`compartment_id` is a read-only String on each Workspace returned by the Anthropic Terraform provider's `anthropic_workspaces` data source. It identifies the Workspace's encryption compartment. When configuring an AWS KMS customer-managed encryption key (CMEK) that isn't bound to a user profile, this value is referenced in the KMS key-policy condition so that the key is scoped to the compartment. GCP and Azure work differently: Anthropic enforces the compartment binding there automatically, and the key configuration does not need to reference the value.